# Questions and Answers: The TranscriptionManager Example for the Zoom Video SDK for Web

`TranscriptionManager` is an example JavaScript class in the Video SDK for Web live transcription guide of the Zoom plugin, a partner-built Claude plugin in anthropics/knowledge-work-plugins.

**How is it set up?** The constructor takes the SDK `client`. The `init()` method obtains the transcription client with `getLiveTranscriptionClient()`, a call made after joining the session, and registers listeners for `caption-message`, `caption-status` and `caption-enable`.

```javascript
const transcriptionManager = new TranscriptionManager(client);
transcriptionManager.init();

transcriptionManager.onTranscriptionUpdate = (transcriptions) => {
  renderTranscriptions(transcriptions);
};
```

**Where does unfinished text live?** Interim captions, those whose `done` field is false, go into a Map under the key `${userId}-${source}`, where `userId` identifies the speaker and `source` is 'caption' or 'translation'. A newer interim result replaces the older entry under that key.

**What happens when a caption becomes final?** Once `done` is true, the class deletes the key from the Map and pushes the text onto its list of final transcriptions.

**In what order does the update callback receive entries?** Final transcriptions come first, and the interim ones currently in the Map follow.

**Why does `getHistory()` test for a Promise?** The underlying method, `getFullTranscriptionHistory()`, returns the whole history but may return a Promise when the history is large (100,000+ records). The class awaits the result in that case.

```javascript
async getHistory() {
  const history = this.transcriptionClient.getFullTranscriptionHistory();
  if (history instanceof Promise) {
    return await history;
  }
  return history;
}
```

**How does it turn translation off?** Its `disableTranslation()` method calls `setTranslationLanguage()` without an argument, which is how the SDK disables translation.

```javascript
async disableTranslation() {
  await this.transcriptionClient.setTranslationLanguage();
}
```